# What Claude Code permission rules do and where they stop

Permission rules in Claude Code come in three kinds: `allow` runs an action without asking, `ask` requires confirmation, and `deny` refuses it. A team can commit all three in `.claude/settings.json`:

```json
{
  "permissions": {
    "allow": ["Bash(npm run *)"],
    "ask": ["Bash(git push *)"],
    "deny": ["Read(./.env)", "Read(./.env.*)", "Read(./secrets/**)"]
  },
  "hooks": {
    "PreToolUse": [
      {
        "matcher": "Bash",
        "hooks": [
          { "type": "command", "command": "\"${CLAUDE_PROJECT_DIR}\"/.claude/hooks/block-rm.sh" }
        ]
      }
    ]
  }
}
```

Here npm scripts need no approval once the person trusts the folder itself, git push commands get a confirmation, and env files and the secrets folder are denied. Rules match what is written, so `Bash(git push *)` misses `git -C . push`. A `Read` denial reaches the file tools and recognized file commands like `cat`, yet `grep -r` run from the directory holding the file can still read it.

The hook is a separate mechanism. Before every Bash tool call, Claude Code runs the repository's `block-rm.sh` script, which can block that call.

Administrators use the same rule syntax in managed settings, the configuration an organization deploys:

```json
{
  "permissions": {
    "deny": ["Bash(curl *)", "Read(./.env)", "Read(./secrets/**)"],
    "disableBypassPermissionsMode": "disable"
  },
  "allowManagedPermissionRulesOnly": true
}
```

On every machine the file reaches, curl commands and reads of the project's `.env` file and secrets folder are denied. The limits carry over: the curl rule matches commands only as Claude writes them, and the read rules cover only the file tools and recognized file commands. The other two keys tighten control. `disableBypassPermissionsMode`, nested in `permissions`, takes the bypass-permissions mode out of every session, and the top-level `allowManagedPermissionRulesOnly` limits which rules from user, project, and local settings apply.